**Stuck without an identity provider**

*Solo developer here. The cURL example I found for creating a Managed Agents session reads `ANTHROPIC_AUTH_TOKEN`, obtained through Workload Identity Federation. I only have the API key from the quickstart, so I guess I'm blocked until I set all that up?*

You aren't blocked. Workload Identity Federation, where a workload trades its identity token for an access token, is one way to authenticate session requests in Claude Managed Agents (beta). The Claude API also accepts other credentials, and your quickstart API key is among them.

If your sessions run in self-hosted sandboxes, don't forward that API key or the environment key into a sandbox. The worker inside authenticates with the work item's secret, passed as `ANTHROPIC_WORK_SECRET`.